The bookkeeper at a small studio asks which vendor will invoice them for the writing assistant in their screenplay editor for Mac. The engineer who built it on Apple's Foundation Models framework had guessed that the cost would be covered by Apple, because the framework is Apple's.

The charge comes from Anthropic. The editor calls Claude through Claude for Foundation Models, a beta Swift package targeting the OS 27 betas, and all usage through that package is billed to the developer's Anthropic account. The rates are standard API pricing.

This has a practical prerequisite for the studio: its organization must have either an available credit balance or an active billing method. The bookkeeper should budget for the assistant as Claude API usage on the studio's own Anthropic account and confirm that one of those two payment arrangements is in place.